**Do I have to be a Global Administrator to connect our Entra tenant for Claude's label blocking?**

No. For sensitivity label blocking (beta, Enterprise plans), the Microsoft account you sign in with needs one of these roles:

- Global Administrator
- Privileged Role Administrator
- Compliance Administrator
- Compliance Data Administrator
- Security Administrator
- Azure Information Protection Administrator

If your organization uses Privileged Identity Management, activate the role before signing in. The first time, Microsoft may also ask for an admin's approval. A Global Administrator or Privileged Role Administrator can approve while connecting. With any of the other four roles, ask one of them to approve, then connect again.